`transcripts_deleted` and `session_files_deleted` are count attributes on Claude Code's `claude_code.retention_sweep` OpenTelemetry event (v2.1.227 or later), present when `result` is `"complete"`. `transcripts_deleted` is the number of session transcripts that the retention cleanup sweep removed, where a transcript is a top-level `~/.claude/projects/*/*.jsonl` file. `session_files_deleted` is broader: it covers those transcripts and also per-session companion files such as sidecars, recordings and tool results.